**`/copy` as the suggested fallback in the Claude Code sandbox**

`/copy` is the command that Claude Code's sandbox guidance points to when a clipboard command does not work. Version 2.1.267, released on September 9, 2026, improved that guidance so that Claude suggests `/copy` after a clipboard command fails inside the sandbox. `pbcopy` was the example given of such a clipboard command.